**Making sure the copied ID belongs to the right workspace**

An AWS KMS key policy for Anthropic CMEK (customer-managed encryption key) permits a workspace by listing its compartment ID. In the Claude Console, the ID on screen depends on which workspace is picked in the dropdown menu at the top of the page. With the correct workspace chosen, look for the **Encryption key** heading and copy the **Compartment ID** beneath it. All of this happens on the Data retention page, at https://platform.claude.com/data-controls/retention.